An in-house lawyer at a furniture retailer has an offer letter for a store manager and wants to know which local hiring rules could affect it. The hiring-review skill in Anthropic's employment-legal plugin (GitHub repository anthropics/claude-for-legal) handles this in Step 4 of its workflow. It tells Claude to check the jurisdiction table in the plugin's configuration file:

```
~/.claude/plugins/config/claude-for-legal/employment-legal/CLAUDE.md
```

Claude is then to research four common categories for each hire: pay transparency, ban-the-box rules on criminal-history inquiries, salary-history limits, and required offer-letter or onboarding notices. The skill researches these rules per hire instead of storing them, and its instruction is short: "Cite primary sources. Verify currency." The lawyer receives a draft for attorney review in which each requirement is either researched and cited or flagged as needing research.